A director oversees a team that refused the company's in-house chat assistant, worried it would be abandoned and force another migration. She wants to know whether a team like that ever comes around.

Carvana had such a team. Its wholesale platform team chose not to adopt Carvana's homegrown Slack bots because it was uncertain how long they would be supported or whether another migration would soon follow. According to Anthropic's case study, that same team went all in on Claude Tag, Anthropic's AI agent for Slack. Alex Devkar, Carvana's SVP of Engineering and Analytics, explained the change: "Once the team saw that Claude Tag had the capabilities and controls it needed, they were able to adopt with confidence." The team relies on Claude Tag in production, for example to trace a vehicle's status by running its VIN through Carvana's data warehouse.